IM detection is the first check in the math reference of Anthropic's `k12-lesson-differentiation` skill. IM stands for the Illustrative Mathematics curriculum. Before anything else, Claude is told to look anywhere in the conversation for an explicit name ("IM", "Illustrative Mathematics", "IM 360"), for IM-specific terminology (MLRs, cool-down, "Stronger and Clearer Each Time", launch-explore-discuss structure, IM unit or lesson references), or for an uploaded IM teacher guide. If IM use is confirmed, the lesson is treated as IM-confirmed throughout, and the teacher plan uses IM discourse language and structures.